**Q: What complete apps built on Claude Managed Agents can I find on GitHub? I've been through a few notebooks and want something fuller.**

Look in the `managed-agents` directory of anthropics/claude-quickstarts, which holds full apps built on Claude Managed Agents, Anthropic's hosted runtime for stateful, tool-using agents. They include:

- a Slack bot and a Linear bot
- the Sentry triage agent
- the road trip planner
- the MCP server
- the self-hosted sandbox variants

These are named as examples, so the list may not be complete. The self-hosted sandbox variants used to live in the `managed_agents` directory of anthropics/claude-cookbooks, which now holds notebooks.